**What belongs in CLAUDE.md**

The CLAUDE.md file is where Claude Code keeps always-on instructions, since it loads into every conversation. Three kinds of content suit it: project-wide standards that always apply, constraints such as "never modify the database schema", and framework preferences and coding style. All three are relevant regardless of which task the user brings to a given conversation.